**Code review: Claude Code `managed-settings.json` for a gateway rollout**

```json
{
  "forceLoginMethod": "gateway",
  "gatewayInternalNetworks": ["203.0.113.0/24"],
  "forceLoginOrgUUID": ["xxxxxxxx-xxxx-xxxx-xxxx-xxxxxxxxxxxx", "yyyyyyyy-yyyy-yyyy-yyyy-yyyyyyyyyyyy"]
}
```

**`forceLoginMethod`: incomplete.** From a managed source on the machine, `"gateway"` makes `/login` open straight on the Cloud gateway screen with no login-method picker, and `forceLoginGatewayUrl` would do the same. Please set both keys so the screen connects, by adding `"forceLoginGatewayUrl": "https://claude-gateway.example.com"` with our real address.

**`gatewayInternalNetworks`: needed, but the value must change.** Our internal network is numbered from public IPv4 space, and without this key `/login` connects only to gateways on private addresses. However, `203.0.113.0/24` is a documentation range, which Claude Code refuses, along with ranges that VPN and NAT64 clients use locally and reserved space that no network is numbered from, such as multicast. Substitute our own block. If we list more, the limit is four CIDR blocks, each between `/8` and `/32`, with no overlap among them or with private space. Machines need Claude Code v2.1.268 or later.

**Network path: please confirm.** A gateway in a listed block is accepted over a direct connection only, and the developer machine's address on that connection has to fall inside the same block.

**`forceLoginOrgUUID`: valid.** The key takes one UUID as a string or several as an array of strings. This array accepts logins from either organization and pre-selects neither, whereas a single UUID would pre-select its organization during a claude.ai or Claude Console login. Removing the key restores the default, under which any organization can log in.